Four quick questions screen an outreach email for signs of machine writing before a small business owner reads it. They ask whether the draft uses any phrase foreign to the owner, whether it begins by complimenting the prospect's business, whether swapping two words would let it go to another company, and whether each sentence is one the owner would say aloud. These are the "four fast checks" of the Slop Test, used by the outreach-composer skill in Anthropic's small-business plugin.